**Q: I've been telling teams that a pilot using real customer data still has to go through AI triage like a full rollout. Is that how the ai-governance-legal plugin sees it too?**

Yes. The plugin's use-case-triage skill, in Anthropic's claude-for-legal repository, addresses the "We're just piloting" argument directly. It holds that a pilot touching real employee or customer data is not exempt from triage or from impact assessment. Claude is told to apply the same classification (approved, conditional or not approved) that the use case would otherwise receive. If the conditions attached to that classification include an impact assessment, the skill says the pilot should have one too.